An on-call lead wants Claude to check a vendor's keyless status API at `status.example.org` from several incident channels in Slack.

A Claude Tag domain entry fits. It allowlists one hostname, attaches no credential, and covers every channel its bundle applies to. A bundle is a named set of access, and when several bundles apply to a channel, the entries of all of them apply.

With the **Owner** role or the **Claude Tag Admin** permission, she opens **Organization settings > Claude Tag**, selects the **Bundles** tab under **Claude's access**, and opens the bundle. Under **What's in it** she clicks **Add**, chooses **Domain**, enters `status.example.org`, leaves the other fields unchanged, and clicks **Add**.

For only one workspace or channel, she would open that place's page from the **Channels** tab, click **Add** under **Claude's access**, and select **Domain**.